**`Remove-Item` and the `cmd` removal built-ins in Claude Code**

PowerShell's `Remove-Item` and the removal built-ins of `cmd` have their own checks in Claude Code. They are handled separately from the critical-path check, which applies to `rm` and `rmdir` commands and guards directories such as the filesystem root, your home directory, and your working directory. The rules for critical paths describe `rm` and `rmdir`, while `Remove-Item` and the `cmd` built-ins follow the checks written for them.